**Briefing: what changed for auto mode in Claude Code 2.1.327**

Auto mode is a Claude Code permission mode in which a safety check decides on some actions. Three changes in version 2.1.327 affect people who run sessions this way.

**Allow rules that run any package.** An allow rule is a permission entry that lets matching commands run. Auto mode now ignores more allow rules that would run any package, and the safety check decides those commands. It also ignores path or version forms of rules that it already ignored. One example of each kind:

```
Bash(pnpm dlx *)
/usr/bin/npm run:*
```

The first runs any package. The second is a path form of a rule that auto mode was already ignoring.

**Reads outside working directories.** The setting `permissions.blockReadsOutsideWorkingDirectories` now covers more Bash commands. It asks about more of them in auto mode and in bypass mode, and it denies some in auto mode. Separately, more Bash commands that name a path under a Read or Edit deny rule are refused by this setting, where earlier versions asked.

**The billed fallback is going away.** Auto mode shows a notice when it falls back to billed classifier requests. As of 2.1.327 that notice says an upcoming release removes the fallback. Once it is removed, each action that the fallback would have checked will be asked about or denied. Version 2.1.327 changed the wording of the notice; the removal itself was announced for a later release.